Generating a database migration and then validating it can be handled by a Claude Code skill that carries its own script. Claude is told to write a timestamp-prefixed file in `migrations/` with up and down functions, run this bundled `scripts/validate-migration.sh`, and report any issues found:

```bash
#!/bin/bash
# Validate migration syntax
npx prisma validate 2>&1 || echo "Validation failed"
```

With `disable-model-invocation: true` (user invocation only) and `allowed-tools: Read, Write, Bash` in its frontmatter, this example appears in the claude-automation-recommender skills reference of the claude-code-setup plugin as create-migration.